One agent per document, across hundreds of documents, with the findings merged at the end: an agent on a self-hosted Claude Managed Agents server can organize a big review job this way. It does so by writing a script that launches the other agents and gathers their results. The server carries out that script as background work known as a workflow run. The capability behind this pattern is dynamic workflows, which is in beta.